A moving company's quote assistant stores data in the company's Amazon S3 bucket under the company's own key. Reading AWS CloudTrail, a developer spots two unfamiliar account numbers and assumes one is an intruder.

Two can be correct. With Enterprise Frontier Safeguards (EFS, in beta on Claude Platform), an organization confirms who reaches its bucket and customer-managed key by reading its own logs, and Anthropic's expected account differs for each.

| Resource | Expected Anthropic caller |
| --- | --- |
| IAM roles that bucket setup created (`AssumeRole` calls, **Event history** in `us-east-2`) | The account in the setup file: `804820989669` in the Claude Console's files |
| Customer-managed key | `userIdentity.accountId` `915198916910`, with `userIdentity.principalId` ending in `:anthropic-cmek` |

She matches each number to its resource. The team's own calls to the key are expected too. If she finds another caller, she contacts the Anthropic account team.